Output token counts climb on each turn for a stock-watchlist explainer on `claude-mythos-5-1`. The app stamps the current time into its system prompt on every request, and it silences the resulting "bound to a different conversation" 400 errors with `thinking.block_binding.prefix_mismatch_behavior` set to `"drop_block"` (beta header `anthropic-beta: thinking-binding-controls-2026-08-01`).

That setting makes the Claude API discard thinking blocks invalidated by earlier changes, and the discarding has two costs. `claude-mythos-5-1` can spend more output tokens reworking reasoning it can no longer read. The prompt cache is also invalidated from the first dropped block onward. Since the timestamp changes every turn, every turn loses the thinking from earlier turns, so the increase recurs throughout the chat.

Evals on the app's own workload should come before any reliance on `"drop_block"`. The better design sends the time as an update at the end of the conversation.